Copying an existing Salesforce event into a new one takes seconds, according to Blackthorn, and a dry-run preview is produced before the clone is made. Claude performs this cloning with the events, sessions and tickets tools of Blackthorn Forge MCP, Blackthorn's MCP server. Creating and updating events, ticket types and sessions falls to that same tool group.